The error `tint2: could not open display` appears when the Docker container for Anthropic's computer use demo is restarted rather than recreated. Its cause is a stale X lock. A fresh container avoids the failure, so the advice is to remove the existing one and start a new one from the image. That advice, to recreate instead of calling `docker restart`, is given by the `verify` skill in the computer-use-demo directory of the claude-quickstarts repository.